A desktop developer at a small tutoring company has downloaded Zoom's Windows Meeting SDK and opened a fresh Visual Studio project. The compiler cannot find the headers, and she does not know where the built program should land.

The Zoom plugin in Anthropic's knowledge-work-plugins GitHub repository has a deployment guide, based on Zoom Windows Meeting SDK v6.7.2.26830, that gives three settings under Configuration Properties:

- General → Output Directory: `...\bin`
- VC++ Directories → Include Directories: `...\h`
- VC++ Directories → Library Directories: `...\lib`

Each path points at one of the SDK's folders. The `\h` folder holds header files, `\lib` holds link libraries, and `\bin` holds the runtime DLLs. Development requires files from all three, while a release requires only the contents of `\bin`, copied to the app's directory.